**I sent a second question with `client.query()` in the Python Agent SDK, but my one `receive_response()` loop had already quit. Do I need a new client, and will Claude forget the first question?**

Keep the client and start a new loop. Each `receive_response()` loop on a `ClaudeSDKClient` stops after the next `ResultMessage`, the message that ends a response, so you need one loop per response. Claude doesn't forget: the client carries the conversation's context from one message to the next.

```python
async with ClaudeSDKClient() as client:
    await client.query("Explain in two sentences what a message queue does.")
    async for message in client.receive_response():
        print(message)

    await client.query("Give one example.")
    async for message in client.receive_response():
        print(message)
```